Disk alerts keep firing on a long-lived host, and Mei finds old folders piling up in `/workspace/_sessions/`. She wrote a nightly cron job to delete them. The host runs the Claude Code self-hosted runner, which executes cloud sessions on a company's own machines (public beta on Team and Enterprise plans).

From Claude Code v2.1.268, `--remove-session-state` has the runner do this cleanup. When a session ends on that runner, whatever the outcome, its per-session directories under `<base-dir>/_sessions/` are removed. The setting is off by default, and its variable is `SELF_HOSTED_RUNNER_REMOVE_SESSION_STATE`.

Two limits matter to Mei. Removal is best-effort: if the runner is killed, or reaches its drain deadline before cleanup runs, the directories stay where they are. And with the flag on, the debug log of a failed or interrupted session isn't kept on disk, so she can't read it there afterwards.